The team behind an automated homework-grading service has tested its agent carefully and worries that the built-in file and shell tools might change underneath it one day. Someone proposes a nightly script that compares tool definitions against a saved snapshot.

Claude Managed Agents already addresses the concern through versioning. The prebuilt toolset is a versioned, static resource. When the underlying tools change, a new toolset version is created, which explains the `_20260401` suffix in the type name:

```json
{ "type": "agent_toolset_20260401" }
```

Because the grading agent's configuration names this specific version, the team knows exactly which toolset it is getting. Changed tools arrive as a new version, and the one they tested against remains static.